After publishing a revised privacy policy on the company website, a compliance director marks the project finished. A colleague asks whether the company makes promises about data anywhere else.

According to the policy-monitor skill in the privacy-legal plugin of Anthropic's anthropics/claude-for-legal repository, it likely does. The skill treats the website policy as only one surface. It says modern privacy programs make binding commitments in at least four more places that regulators actively scrutinize for inconsistencies: cookie consent banners and consent management platforms (CMPs), app store privacy labels, in-product consent flows, and sector-specific notices. Its instruction is "Sweep the surfaces, not just the document." To do this, the director records each surface's location and last-updated date in the plugin's practice profile, so that a sweep with `/privacy-legal:policy-monitor` checks each one against the current policy and flags divergence.